The Anthropic vault sends every MCP credential in the same form, whether its type is `mcp_oauth` or `static_bearer`:

```
Authorization: Bearer <token>
```

Neither credential type has a field for choosing another scheme. As the Sentry autofix quickstart's README explains, Sentry's hosted MCP server takes `Bearer` to mean a token minted by its own OAuth flow. Such a token is bound to the user who approved it and inherits that user's standing in the organization, namely the SSO link, 2FA and membership.